**Running a tool on an MCP server**

Executing one of the tools that a Model Context Protocol (MCP) server provides means telling the server which tool to run and what arguments to run it with. The MCP client, your application's access point to the server's tools, delivers that instruction and then receives the outcome of the execution. The instruction is the message type `CallToolRequest`, and the reply carrying the results is `CallToolResult`.